Where a newly created OIDC federation issuer's signing keys are found shows up in different fields of the Claude API compliance record, depending on the key source. If the issuer publishes its keys at a fixed URL (`jwks_source` is "explicit_url"), that address appears in `jwks_url`, which no other source value includes. If keys come through the discovery document (`jwks_source` is "discovery") and a custom base URL was registered for it, that base appears in `discovery_base`, a field limited to this case. Both belong to the `platform_federation_issuer_created` activity from `GET /v1/compliance/activities`.